**My runner sorts each case's tags alphabetically for tidiness. Any harm?**

Yes, because position carries meaning. For an eval made with `/claude-api build-eval`, `tags` on a `results.jsonl` row is an ordered list, and `tags[0]` is the primary grouping key that becomes the section header in the eval table. Sorting would hand that slot to whichever label happens to come first in the alphabet. Put the cut you care about most at index 0, such as topic, task type or difficulty bucket:

```json
{"tags": ["summarization", "hard", "french"]}
```

Here the case sits under a "summarization" header. The later entries, "hard" and "french", render as chips next to the prompt in both the eval view and the transcript view.